**Q: Setting up a `PreSkillShellCommand` hook to block commands. Is `Bash` enough as the matcher? And what if my script crashes?**

Use `Bash|PowerShell`. Two tools run injected commands (the shell commands that execute while a skill loads in Claude Code), and that matcher covers both, whereas `Bash` alone covers just one.

For crashes, set `onFailure: "block"` on the hook so the command doesn't run when the hook fails or times out:

```json
{
  "matcher": "Bash|PowerShell",
  "hooks": [
    { "type": "command", "command": "${CLAUDE_PROJECT_DIR}/.claude/hooks/block-rm.sh", "args": [], "onFailure": "block" }
  ]
}
```

Here `block-rm.sh` is your blocking script, and this `command` and `args` form is for macOS and Linux. The event requires Claude Code v2.1.332 or later.